`CLAUDE-SECURITY-<timestamp>/CLAUDE-SECURITY-RESULTS.md` is where the Claude Security plugin writes the report of an attack surface analysis, in the folder where you started Claude Code. When the analysis has written patches, `attack-surface-patches/PATCHES.md` beside the report describes them. Both the findings and the patches should be treated as untested until you have checked them yourself.